**`backend: gcs` setup**

`backend: gcs` selects a Google Cloud Storage bucket as the file store, which holds file contents for the preview Files API on self-hosted Claude Managed Agents in Kubernetes. Grant the Storage Object User role on that bucket to the server's workload identity. Then name the bucket in the `server` block of the server values file:

```yaml
server:
  config:
    files:
      store: {backend: gcs, gcs: {bucket: <bucket>}}
```